# Code Review: A German-to-Korean Translation Call to Claude

**Submitted code (Python SDK):**

```python
client = anthropic.Anthropic()

message = client.messages.create(
    model="claude-opus-5-6",
    max_tokens=1024,
    system="Translate this.",
    messages=[{"role": "user", "content": "Wie setze ich mein Passwort zurück?"}],
)
```

**Comment 1: Neither language is named.** The feature is supposed to turn German into Korean, yet the prompt mentions neither. To translate between two specific languages, tell Claude both of them. Claude can detect languages automatically, but spelling out the input and output languages you want improves reliability.

**Comment 2: Limit the reply to the translation.** Ending the instruction with "Respond with only the translation." asks for the translated text alone.

**Suggested revision:**

```python
message = client.messages.create(
    model="claude-opus-5-6",
    max_tokens=1024,
    system="Translate the user's message from German to Korean. Respond with only the translation.",
    messages=[{"role": "user", "content": "Wie setze ich mein Passwort zurück?"}],
)

print(message.content)
```

**Comment 3: Keep native scripts on the reverse path.** When Korean replies are translated back into German, send them to Claude in Korean script. Transliteration, which rewrites text in another alphabet such as Latin letters, should be avoided, because native script gives optimal results.

**Comment 4 (optional): Fluency.** If reviewers find the Korean stiff, extend the prompt to request "idiomatic speech as if it were a native speaker."

**Comment 5: Audience.** Communicating effectively often takes cultural and regional awareness that goes beyond pure translation, so consider who will read the Korean text. General prompt engineering guidance applies to multilingual prompts too and can raise output quality further.